**Two Bedrock strings, which is which?**

*I've seen one Claude Opus 5.5 identifier starting with "global" and another without it. Typo?*

Neither is a typo. A model ID is the string that selects a model in a request, and Claude Opus 5.5 has two prefixed IDs on Amazon Bedrock:

| Platform | Model ID |
| :-- | :-- |
| Amazon Bedrock | `anthropic.claude-opus-5-5` |
| Amazon Bedrock (bedrock-runtime) | `global.anthropic.claude-opus-5-5` |

Pick the longer one, with `global.` in front, when you go through bedrock-runtime, and the shorter `anthropic.` form for Amazon Bedrock otherwise. The bare `claude-opus-5-5` is the ID for other platforms, including the Claude API and Claude Platform on AWS, so being on AWS doesn't by itself mean you need a prefix.